The CFPB Newsroom, at `https://www.consumerfinance.gov/about-us/newsroom/`, is an HTML page covering rules, enforcement, circulars and the blog, and it offers an RSS subscription on the page. According to the Regulatory Source Catalog for the reg-feed-watcher skill in Anthropic's regulatory-legal plugin, verified as of May 2026, the activity log at `consumerfinance.gov/activity-log/` is the broadest single URL for the CFPB. The catalog also notes that major CFPB rules appear in the Federal Register as well.